Backend developer Ivo signs in to Claude Enterprise for the first time after his team's Claude Desktop left its cloud provider. His local MCP servers are there, but his remote connections and several add-ons are missing, and one extension no longer has its key.

Some setup falls to each user after this migration. Ivo sets up his remote connectors again, and he adds back any plugin marketplace that is missing. He then installs the plugins he wants. Depending on what his sidebar shows, he does that in **Plugins** or in **Customize > Plugins**. Even for marketplaces that did migrate, he picks and installs the plugins himself.

Last, he goes through his plugins and desktop extensions and supplies any keys or sign-ins they need.